**MCP client or MCP server: normally one of the two**

An MCP project typically implements either an MCP client, which lets an application communicate with a server, or an MCP server, which provides the functionality that the client accesses. A developer normally does not build both. The Claude Academy course "Claude with Amazon Bedrock" is a deliberate exception: its project contains a client and a server only so that learners can see how the two work together.